A test run finishes, but Claude never hears which test failed: this happens when an agent loop on the Claude Messages API exits while an async tool call (one answered with `status: "running"`) is still open. The outcome was due as a later `tool_result` block, and the stopped loop had no chance to send it. The correct exit condition is that no call is running. Until that holds, the loop keeps going even when a response arrives with no tool call and a `stop_reason` of `end_turn`.